A developer who configures an agent has to say what the agent is and where it runs. The first answer consists of a model, a prompt, tools, and guardrails, which together form a configuration called an agent. The second answer is called an environment: a sandbox container with its networking rules and pre-installed packages, hosted either on infrastructure the customer controls or on Anthropic's cloud. Together with sessions, which are the individual runs, these make up the three primary resources of Claude Managed Agents, built by Anthropic.